To prevent destructive operations and catch anti-patterns when Claude Code works with a CockroachDB cluster, SQL is validated ahead of execution and SQL files get a check once they have been edited. According to the Claude plugin marketplace listing, both checks are the job of safety hooks built into the CockroachDB plugin for Claude Code, the same plugin whose MCP tools include one that executes SQL.